**Q: Offline install of Claude Desktop, auto-updates disabled. If a packaged file fails to install, does the app go and fetch it from Anthropic?**

Not since Claude Desktop v19.28495.1 (2026-12-15). That release changed offline installs in third-party (3P) deployments that have `disableAutoUpdates` turned on. When a packaged file can't be installed on such a computer, Claude asks for a reinstall, and it no longer contacts Anthropic's download server. Both conditions are part of the change: the install has to be an offline one, and `disableAutoUpdates` has to be on. If one of your users reports that Claude is asking for a reinstall on this kind of setup, reinstalling the app is the expected fix.